**MCP prompts**

A prompt, as a Model Context Protocol (MCP) server feature, is a pre-built instruction template. It tells the model to work with specific tools (functions the server runs) and resources (read-only data sources for context). The user controls prompts. "Plan a vacation", "Summarize my meetings" and "Draft an email" are examples of prompts that an MCP server might provide.